In the middle of an afternoon's work for one client, Rafael takes a call from a new one. He wants to record the new engagement now, while the details are fresh, without losing his place in the first.

The matter-workspace skill of the ai-governance-legal plugin, from Anthropic's claude-for-legal repository, allows this. After its intake interview, the `new <slug>` subcommand, where the slug is the matter's short name, writes `matters/<slug>/matter.md`, seeds `history.md` with a single "Opened" entry and creates an empty `notes.md`. The skill then tells Claude not to switch to the new matter automatically. Claude is to ask instead:

```
Want to switch to `<slug>` now? (`/ai-governance-legal:matter-workspace switch <slug>`)
```

Rafael can decline, so the first client's matter stays active, and run the `switch` command later when he turns to the new work.